**Focused memory stores**

Focused stores are a recommended practice for Claude Managed Agents memory stores (beta), which keep agent information across sessions. The idea is to use several small, purpose-built stores in place of one large general-purpose store: one for each user, one for shared domain knowledge, and one for project-specific context. Every store has its own 10,000-memory limit, so narrow scope lowers the chance that any single store fills up.